Monday morning leaves Priya, who sells hand-dyed yarn, with three chores. She needs to see what sold over the weekend, put a new colour up for sale, and correct the details of a customer who wrote in. Her shop already runs on Squarespace.

The Squarespace plugin for Claude is meant in part for people in her position, who are already selling on Squarespace. It lets them see their latest orders, add and update products, and keep customer contacts up to date. All three can happen in the same Claude conversation.

So Priya can ask Claude for her latest orders, then ask it to add the new yarn as a product, and then have it update the customer's contact, without starting a separate conversation for each chore.